**Getting both the HTTP response and the message in PHP**

Sometimes PHP code needs the underlying HTTP response of a Claude API call as well as the parsed message. One request supplies both: the response object comes back first, and its `parse()` method yields the ordinary result. Parameters keep their camelCase names but travel in a single array in place of named arguments. Developers looking for `withRawResponse()` won't find it in the PHP SDK, where the accessor is `->raw`.

```php
$params = [
    'model' => 'claude-opus-5-6',
    'maxTokens' => 1024,
    'messages' => [['role' => 'user', 'content' => 'Hello']],
];

$response = $client->messages->raw->create($params);
$message = $response->parse();
```